**Q: The estimate for hill-climbing our Claude app's eval came back higher than we'd like. What can we cut?**

Four levers reduce the spend: run fewer rounds, run fewer reps (repetitions per case), switch to a cheaper judge model, or trim the set to its discriminating cases.

Trimming has a procedure:

1. From the baseline run, rank the cases by cross-rep variance, meaning how much each case's result varied between repetitions.
2. Keep the top K cases and iterate on those.
3. At the end, run the full set on both the baseline and the winning version to confirm the result.

Agree on the choice openly with whoever approves the budget before the loop runs.